Creating the Claude API audience app registration in Microsoft Entra ID yields a client ID GUID, written `<APP_ID>`. Entra places this GUID in the `aud` claim of the v2.0 tokens it issues for that audience. Whichever other claims your Anthropic federation rule matches to authorize Azure workloads, it also needs this value, character for character as the token shows it, in the rule's `audience` field.